*I'd rather rank review findings in my own code than have Claude Sonnet 5 decide what I see. Any wording I can paste in?*

Anthropic's recommended language asks for everything, including uncertain and low-severity issues, with labels your filter can sort on:

```text
Report every issue you find, including ones you are uncertain about or consider low-severity. Do not filter for importance or confidence at this stage - a separate verification step will do that. Your goal here is coverage: it is better to surface a finding that later gets filtered out than to silently drop a real bug. For each finding, include your confidence level and an estimated severity so a downstream filter can rank them.
```

Claude Sonnet 5 is told to leave filtering to a later step and to attach confidence and severity to each finding.